**Q: New here. I added the Parallel plugin to Claude, but I don't have Parallel's command-line tool yet. Is there something that gets me set up?**

Yes. The Parallel plugin in the Claude marketplace includes a skill named `parallel-cli-setup` for that purpose. CLI stands for command-line interface, and the Parallel CLI is the command-line tool you mean.

The skill's description lists its jobs: install or upgrade the Parallel CLI, authenticate, and check the account balance. Installation is the part you need first, and the upgrade function applies if the CLI is already present. Other parts of the plugin make use of the CLI: `parallel-decide` is described as CLI-backed, and `parallel-subagent` runs `parallel-cli` commands.